**Thread helper: resuming a paused turn**

The thread helper is the Claude SDK helper for message threads, and it sends the resumption token on your behalf when you resume a turn paused under Resumable Messages (beta). There are two ways to resume on it. One is to create a new tool runner on the thread. The other is to send a request that has no messages. In both cases your code doesn't pass the token itself.